**Q: So anything I tell Claude about my money is automatically kept out of model training, wherever I say it?**

Not wherever you say it. The commitment depends on where the conversation takes place. Personal Finance in Claude, the feature for asking about connected bank and card accounts, has its own hub, and Anthropic says that conversations with Claude in the Personal Finance hub aren't used to train its models.

Outside the hub, your privacy settings apply to anything you share with Claude. If you discuss your spending in a chat elsewhere in Claude, those settings govern it, and the hub's rule doesn't. Anthropic's Privacy Center has more details, and the Help Center covers how your data is used and kept.